Ninety-four people finished the whole interview, survey module included, out of 129 who began one. The remaining participants left partial interviews. All of them were Claude Academy participants describing how they vetted the quality and accuracy of Claude's outputs. The figures of 129 started and 94 complete describe the sample of the September 2026 Anthropic Education Report titled "How people check Claude's work".